# Incident review: an overload counter that stayed at zero in a Java service

**Summary.** A service built on the Anthropic Java SDK counted Claude API overloads by catching `OverloadedException`. Its logs showed responses with the type `overloaded_error`, yet the counter did not move.

**Cause.** Those responses had HTTP status 503. SDK error classes follow the HTTP status and the error code, and they ignore `error.type`, the category string in the JSON error body. `OverloadedException` corresponds to status 529 only. A 503 with `overloaded_error` counts as an ordinary 5xx, so it reached the `InternalServerException` handler.

**Status classes.** The package `com.anthropic.errors` supplies `BadRequestException` (400), `UnauthorizedException` (401), `PermissionDeniedException` (403), `NotFoundException` (404), `ConflictException` (409), `ContentTooLargeException` (413), `UnprocessableEntityException` (422), `RateLimitException` (429), `GatewayTimeoutException` (504) and `OverloadedException` (529). `InternalServerException` takes every 5xx, including 500, 504 and 529. Classes for single error codes sit in another package, as with `com.anthropic.models.EnforcedSpendLimitReachedException`.

**Fix.** The counter now reads the error's `type()`. That method returns an `Optional`, as does `errorCode()`, so the handler allows for an empty value.

**Gaps found during the review.**

1. Nothing handled a 402 billing error, which has no dedicated class. The team added a catch for `AnthropicServiceException` that compares `statusCode()`.
2. Error events inside streams were mixed with error responses, because `AnthropicServiceException` covers both. A catch for `SseException` now comes before it and takes the stream events.
3. Network trouble went unhandled. `AnthropicIoException` now covers connection failures, client timeouts and connections that drop in mid-stream.
4. `AnthropicException`, which catches all of the errors above, became the last handler.